New hires at a logistics company ask an onboarding bot about vacation days, expense rules and shift swaps. The bot's TypeScript code places the employee handbook, about 50KB of text, in the `system` prompt for `claude-opus-5-6`. The questions keep changing, but the handbook goes out unchanged every time and is charged at full input price on each call.

Prompt caching in the Claude API is meant for this shape of traffic, where the same large context is sent again and again across requests. After a first request at full cost, subsequent requests are cheaper for the cached portion, at a cache read price that varies by model.

```typescript
const response = await client.messages.create({
  model: "claude-opus-5-6",
  max_tokens: 16000,
  cache_control: { type: "ephemeral" },
  system: handbookText, // about 50KB
  messages: [{ role: "user", content: "How do I swap a shift?" }],
});
```